A failing call made through a Claude API SDK is attempted as many as three times by default: the original try plus two retries. A developer who wants a different count, or a single attempt with no retries, changes one setting on the client, where `0` means retries are off. That setting is written `option.WithMaxRetries()` in Go, `.max_retries()` in Rust, `MaxRetries` in C#, `.maxRetries()` in Java, and `maxRetries` in both PHP and TypeScript. Its base name is `max_retries`.